**Limits of the round-0 diagnostic**

The round-0 diagnostic has a narrow mandate within a Claude cost search over model tiers and effort levels. Its profile of the workload determines one thing: which cells receive the budget for repeat runs. It has no say over the entry point of the staircase walk, the step-by-step search through the grid. Even when the diagnostic suggests that a bottom-row tier will win, the walk begins at the highest cost-plausible new-generation tier at low effort.